Before asking his team to adopt a new intake step, a head of legal wants to know what the result will look like on the page. The use-case-triage skill in Anthropic's privacy-legal plugin (GitHub repository anthropics/claude-for-legal) returns one of four classifications: PROCEED, PIA REQUIRED, DPIA MANDATORY or STOP. PIA stands for privacy impact assessment and DPIA for data protection impact assessment. The label comes with supporting material: the output also gives the reasoning, a conditions table if one is required, and cross-plugin handoffs. A team member runs `/privacy-legal:use-case-triage` with a description of the activity and receives those parts together. The plugin treats the result as a draft for attorney review, so a lawyer on his team still reviews, verifies and decides.